**I deleted a memory on Amazon Bedrock, but List Memory Versions still shows its old versions. I thought a delete wiped the whole history. Is this a bug?**

That's the intended behavior. The beta Delete a Memory endpoint of the Claude API on Amazon Bedrock removes the memory but leaves its versions alone, and List Memory Versions continues to return them for as long as they are retained.

Retention is counted per version: each one is kept for at least the version retention period, starting from when that version was written. The exception is deleting the memory store itself, in which case that minimum doesn't apply. Seeing versions after a successful `DELETE /anthropic/v1/memory_stores/{memory_store_id}/memories/{memory_id}` therefore doesn't mean that the delete failed.